Seeing how an edit spreads through the rest of an agreement is the goal behind a set of capabilities advertised in the Claude marketplace. To get there, the listing says, definitions can be resolved, cross-references validated, dependencies mapped and structural diffs run. These capabilities are claimed for the MCP server from Definely, a plugin described as structured contract review tools for legal teams.